Mounted repositories are fixed for a session's lifetime in Claude Managed Agents (beta), but the token behind each one is not. To swap in a fresh GitHub Personal Access Token while the session keeps running, look up the `id` of the `github_repository` resource, either in the session creation response or through `resources.list()`. Then pass it to `client.beta.sessions.resources.update`, shown with the TypeScript SDK:

```ts
await client.beta.sessions.resources.update(repoResourceId, {
  session_id: sessionId,
  authorization_token: process.env.GITHUB_TOKEN,
});
```